A safety coordinator at a foundry asks what the morning page says on a day when the automated check for hazardous machines breaks. She fears readers would treat silence as an all-clear.

The `daily-production-report` skill in the Claude for Manufacturing plugin has a fallback. If its lockout script, `pulse_compute.py`, cannot run or fails, the skill tells Claude to build both lists from all the records. These are *The lockout list* and *Down or under repair*. Claude is then to write this text:

"Follow your plant's lockout procedure before anyone works on a machine. This is not a safety assessment, and a machine this report does not name is not cleared."

The wording sends people to the plant's own procedure and states directly that a machine's absence from the report does not clear it for work.